Quotes at a 3D-printing shop depend on an 800-line program that estimates material use. The developer has been pasting all of it into the conversation so that Claude can work out prices, which leaves little room for the customer's messages.

Bundling the program as a utility script in an Agent Skill removes that cost. A Skill is a folder of instructions and files that lives in a code execution environment with bash. Claude can run a script through bash without loading its full contents into context, and only what the script outputs consumes tokens.

The shop's `SKILL.md` needs just a line that says to execute it, such as "Run `estimate_material.py` to calculate material use". Starting with "Run" signals execution, whereas "See" would direct Claude to read the code as reference. A few lines of printed results then take the place of 800 lines of code.